**Decision guide: changing a legal-builder-hub configuration**

The legal-builder-hub plugin in Anthropic's anthropics/claude-for-legal repository stores the answers from its cold-start interview as a practice profile, and every one of those answers can be changed afterward. The right route depends on the size and kind of change.

**A quick, small change.** Open the file and edit it. The configuration is plain text that you can read and edit directly:

```
~/.claude/plugins/config/claude-for-legal/legal-builder-hub/CLAUDE.md
```

**One part of the profile is out of date.** Re-interview that part only:

```
/legal-builder-hub:cold-start-interview --redo <section>
```

**The whole profile needs redoing.** Run the full re-interview:

```
/legal-builder-hub:cold-start-interview --redo
```

**You want to know what is connected.** Re-check the integrations:

```
/legal-builder-hub:cold-start-interview --check-integrations
```

**A skill's output feels off.** The interview's closing note says this is usually a position to tune. You can say something like "update my playbook to prefer X" or "change my escalation threshold to Y", and the relevant skill will write the change. The note describes the profile as getting better as you use the plugins.

**Recommendations feel off.** According to the cold-start-interview skill, the profile is usually the fix.

The skill names three settings as the ones most commonly tweaked later. The first is the set of watched registries, where sources of community skills are added or dropped. The second is the update preference, which is notify vs. manual. The third is the scope of the practice profile, widened by adding an industry or a second practice type as the work shifts.